Before a hand-built `messages` array goes to production on Claude Mythos 5.2, find out whether the code changes past turns, since such edits invalidate thinking blocks. Test against `claude-mythos-5-2` by sending the `thinking-binding-controls-2026-08-01` beta header, setting `prefix_mismatch_behavior` to `"drop_block"`, and logging `input_transformations`. From then on, keep the history append-only, which has the side benefit of a warm prompt cache. The logged entries that need fixing, every one of them, are those marked `prefix_binding_mismatch`.